**Q: The `--good` color in the Claude for Manufacturing palette looks nice. I figure it's fine to use it as a brand color for page headings?**

It is not. The plugin's artifact style guide marks that token as one of three semantic colors, which carry status meaning, and says they are "never repurposed as branding." In light mode the three are `--good` at `#2E7248`, `--warn` at `#A8641A` and `--critical` at `#A93226`. Each one has a matching `-soft` tint variant. The palette has a separate primary accent token, `--accent`, outside this semantic group.

```css
:root {
  /* Semantic, never repurposed as branding */
  --good: #2E7248;
  --good-soft: #E3EFE7;
  --warn: #A8641A;
  --warn-soft: #F7EBDA;
  --critical: #A93226;
  --critical-soft: #F9E9E7;
}
```